**Local session retention periods at a glance**

Local session retention in the Compliance API sets how long Anthropic stores captured content from Claude Enterprise sessions on users' machines:

- **Default:** 6 years from capture.
- **Finite custom conversation retention period**, set for chats or for all data by the organization that ran the session: it replaces the default, whether shorter or longer.
- **HIPAA readiness enabled:** 30 days from capture, or the custom period if that is shorter. The 6-year default does not apply.